A moderator on a hobby-photography forum removes a spammer by cutting the link to the spammer's Claude account, and an hour later the same person is logged in and posting again. Unlinking in Sign in with Claude (beta) ends the sign-in connection, the lasting link that lets the app get new ID tokens without another sign-in. It doesn't block the user, so nothing prevented a fresh login. It also doesn't change the user's `sub`, the value in the ID token claims that identifies them. Because the `sub` survives an unlink, the forum can use it for a ban: to stop someone from signing in again, the app blocks that `sub` itself. The developer records the spammer's `sub` in the forum's own block list and rejects any later sign-in whose ID token carries it.